**Precision is earned by evidence: sizing Claude API cost levers**

Anyone lowering Claude API spend works through a set of levers, meaning changes such as prompt caching, batch processing or lower effort. Each lever receives a savings ceiling, the most it could remove from the bill. The ceiling has two ingredients. One is the workload's own spend on the tokens that the lever touches, whether measured or estimated. The other is the measured expectation for that lever, quantified on Anthropic's Cost Optimization page.

The first ingredient sets the unit. When the spend comes from the usage and cost reports, the ceiling may be a dollar range, and it carries the label `measured`. When the only data is the `usage` values that the application logged, the ceiling is a percentage of the current bill. When the analyst has read the request-building code and nothing more, the ceiling is a relative bucket: "largest / medium / small", or an order-of-magnitude band. A code-only profile contains no specific savings figures at all.

A bill total quoted by the user sits in the middle tier, beside app-side logs, even though it arrives in dollars. One total does not show how the money divides among spend components. The claim therefore stays a percentage, and dollars may follow only in the form "(~ $Y at your reported $X/mo)", which marks them as the user's own arithmetic.

The second ingredient imposes its own limit. Per-model figures change with each model release, so any such figure is taken from a fetched copy of the Cost Optimization page. A number recalled from memory does not qualify. If the fetch failed, the ceiling that depended on it is carried as a relative bucket.